**Graceful shutdown is configured, yet launches still die**

Even with a generous shutdown wait, Marguerite finds half-finished job submissions whenever she restarts her service under systemd. She administers the orchestrator for Claude Code self-hosted environments (public beta on Team and Enterprise plans), started with `--shutdown-drain-sec` (Claude Code v2.1.299 or later) so its `spawn-runner` hooks, which start runners, can finish after `SIGTERM`.

The wait works only when the process supervisor sends one `SIGTERM`, to the orchestrator process alone. Two things break it. A second `SIGTERM`, such as one from her restart script, cuts the wait short. And systemd's default `KillMode=control-group` signals the hooks too, so a hook can die before submitting its workload.

Marguerite removes the extra signal, then checks her hook before changing `KillMode`. `KillMode=mixed` suits hooks that submit work to a platform and exit, but runners started inside the orchestrator's own unit would get `SIGKILL` without draining.